A retired teacher researching public schools for her grandchildren wants New York City records inside Claude, but she has never registered with the service that supplies them. She expects to hunt for a separate sign-up form before she can begin, and she asks her son where to find it.

She can go straight to signing in. Akil — New York City, the Claude plugin for the city's public records, offers two ways to do it: with Google, or with an email code. If she is new, Akil creates her free account during that sign-in, so registering and signing in happen in the same step. She can pick Google if she has an account there, or choose the email code otherwise. Neither route calls for a credit card or a paid Akil plan, though Claude may have its own plan or workspace requirements.